**Does every Claude API app need a preserved-thinking migration?**

No. On models with preserved thinking, such as Claude Fable 5.2, Claude Fable 5.1 and Claude Haiku 5.5, each `thinking` block's `signature` records the top-level `system` prompt, the set of `tools` and every message before the block. The API requires those to match when you send the transcript back. If your harness (the code that builds each request) never changes earlier turns, the system prompt or the tool list between requests, the record keeps matching and you have nothing to migrate. Check indirect changes before concluding that: different bytes behind a URL, an unpinned MCP tool list, or a proxy that alters requests all disqualify a harness from this exemption.